**Deploying a TypeScript app that calls Claude on Amazon Bedrock. How does it decide which AWS region to use?**

The `AnthropicBedrock` client, the default export of `@anthropic-ai/bedrock-sdk`, follows a short order. It uses the `awsRegion` option if you pass one, otherwise the `AWS_REGION` environment variable, and failing both it sends the request to `us-east-1`. It does not read `~/.aws/config` for the region, so a region saved only there has no effect.

Setting the option removes the guesswork:

```typescript
import AnthropicBedrock from "@anthropic-ai/bedrock-sdk";

const client = new AnthropicBedrock({
  awsAccessKey: "<access key>",
  awsSecretKey: "<secret key>",
  awsSessionToken: "<session_token>",
  awsRegion: "us-west-2"
});
```

The other three options carry your AWS credentials, and `awsSessionToken` is the one for temporary credentials.